Removable drives, such as USB sticks and SD cards, can hold workspace folders in Claude Desktop on third-party (3P) on Windows. A user can attach a folder on one, and the agent's file tools work in it. Shell commands cannot reach it, because the sandbox VM where the agent runs code does not mount removable drives. Copy the relevant files to a local folder before running a script or build against them.